HIPAA readiness on Claude Models on Google Cloud (Anthropic managed) is an organization-wide configuration. It isn't inherited from any other Anthropic organization that your company has. After it is enabled, it is permanent, and an administrator has no way to disable it. Before turning it on, review the feature eligibility table and the "What HIPAA readiness does not cover" information.